A nurse building a timeline of a patient's tests finds a note that says only "June 2020". Her spreadsheet habit is to fill in the first of the month, although the note never names a day.

The clinical-note-extract skill in Anthropic's anthropics/healthcare GitHub repository rules that out. It says to capture dates at the precision the note gives, so "June 2020" stays `"2020-06"`, and it says never to invent a day. The validation follows the same standard. The `date` check, run by the orchestrator after extraction, takes no parameters and confirms that `value` parses as a date at the precision the note gave.

```json
"test_date": { "desc": "date the PFTs were performed", "check": {"kind": "date"} }
```

For the nurse's note, the expected value is the year and month alone.